The `model` parameter on Claude Platform on AWS accepts the first-party Claude API's model IDs unchanged. Claude Fable 5.2 is `claude-fable-5-2`, Claude Opus 5.6 is `claude-opus-5-6`, Claude Sonnet 5.6 is `claude-sonnet-5-6`, and Claude Haiku 5.5 is `claude-haiku-5-5`. The naming styles associated with Amazon Bedrock, ARNs and the `anthropic.` prefix, have no place in this value.